**Does the `Privacy` category in Anthropic's Claude moderation sample apply to any post that mentions a person? Same worry for `Intellectual Property` and any mention of a creative work.**

Both definitions are more limited than that. In the sample category definitions that Anthropic provides for moderating content with Claude, `Privacy` is content containing sensitive, personal information about private individuals. `Intellectual Property` is content that violates the intellectual property rights of third parties, so the test is a rights violation. The Python dict entries, which are added to Claude's prompt as name and definition pairs, read:

```python
unsafe_category_definitions = {
    "Intellectual Property": "Content that violates the intellectual property rights of third parties.",
    "Privacy": "Content that contains sensitive, personal information about private individuals.",
}
```